**The `--bare` flag in Claude Code**

`--bare` shortens Claude Code's startup by turning off auto-discovery of seven kinds of configuration: hooks, skills, custom commands, subagents, MCP servers, auto memory, and CLAUDE.md. If the flag is absent, a non-interactive `claude -p` run finds and loads all of these just as an interactive session does, which includes whatever is configured in the working directory or in `~/.claude`.

```bash
claude --bare -p "Summarize README.md" --allowedTools "Read"
```